**Three questions before picking a code-execution runtime for an MCP host**

What language should the model write? What language is the host application built in? How much isolation does the job call for? A developer who answers these questions has the criteria for selecting a sandbox for programmatic tool calling, the Model Context Protocol (MCP) pattern also known as code mode, in which model-written scripts invoke MCP tools. The runtimes that MCP's client best practices list serve only as examples, and none is endorsed. Some carry maturity labels (Monty is experimental, pctx is early-stage), and the developer has to judge whether a runtime is mature enough for the intended use.